Whether a Linux machine can run Anthropic's desktop client comes down to its distribution and CPU. Ubuntu from version 22.04 onward and Debian from version 12 onward qualify, on either arm64 or x86_64 hardware. Derivatives built on Debian that meet the same bar might work too, though they receive no official testing. These are the requirements of the Claude desktop app for Linux, which is in beta.